In the TypeScript code of a film-festival submission screener, the same string is pasted beside a dozen calls. An earlier developer worried that Anthropic's hosted agents would need it on every request and added it everywhere by hand.

That string is `managed-agents-2026-04-01`, the beta header for Claude Managed Agents, Anthropic's hosted surface for stateful agents. The worry was half right, since the header is required. The manual work was unnecessary for four families of calls, because the Anthropic SDK sets the header automatically on all of them:

```text
client.beta.agents.*
client.beta.environments.*
client.beta.sessions.*
client.beta.vaults.*
```

Wherever the screener works with agents, environments, sessions or vaults through those SDK methods, the pasted copies can go. The requirement itself stays in force: the header is still sent on those calls, and only the job of adding it passes from the developer to the SDK.